**Retention of captured local session content**

The retention period for local session content in the Compliance API is 6 years from capture by default. Local sessions are those that Claude Enterprise users run on their machines. If the organization that ran the session has set a finite custom conversation retention period, that period applies instead, whether shorter or longer. The setting is on the Data and privacy page under Organization settings in claude.ai. Only a period for chats or for all data counts; project and artifact periods have no effect. Organizations with HIPAA readiness enabled do not use the 6-year default.